For an admin panel at a landscaping software company, a developer wants a padlock icon beside each claude.ai project that opens only on registered laptops. He also worries that such projects lose their cost labels.

The restriction is protection with trusted devices. It applies to projects in the new projects experience and lets people use a project only on a device that they registered as trusted.

The icon can't be filled in from an API, because no API shows which projects are protected. The labels are safe: a protected project keeps its project tags (beta, header `ce-project-tags-2026-10-09`). His panel can't read them with an Admin API key, though. That key isn't tied to a device, so requests for the project's tags return the same `404` as for a deleted project.